A dedicated connect token for each install limits the effect of revocation on a Claude Enterprise MCP tunnel. An install is the tunnel stack running on one cluster or host, and a single tunnel can have several. When an Owner finds one install's connect token by name on the tunnel's page and revokes it, the remaining installs stay connected, because each of them uses a different token.